Per-user rows for Claude Tag (Claude in Slack) can fall short of the Claude Tag total, because some usage belongs to no single person. `monitoring` usage and `proactive` usage that Claude initiated are examples; these rows, like non-Claude Tag rows, show a null user. The user is given as a Slack ID (`U0123ABCDEF`) rather than a claude.ai ID, in the field `claude_tag_user_id`. The legacy `GET /v1/organizations/analytics/cost_report` (Claude Enterprise plan, `read:analytics` key) fills it only under `group_by[]=claude_tag_user_id`, and pairing it with `group_by[]=rbac_group_id` or `rbac_group_ids[]` is not allowed.